**Our project pins an SDK release from a while back. Can we try async tool calls on Claude without touching it, and what else must be in place?**

Upgrade first. If you send requests through the SDK or the CLI, use the latest version for async tools, the Claude API feature that lets your application answer a slow custom tool call right away and send its result later.

Two other things are required. The model has to be one that supports async tools, so confirm that for the model you use. You also need a tool loop of your own, meaning your application's code that receives Claude's tool calls and sends back `tool_result` blocks.